The `usage` field appears in every Claude API response and reports what the request consumed. It is the after-the-fact measure of a request. Its counterpart is the token counting API, which estimates the tokens of a request before the developer sends it. Both help with tracking a conversation against the context window, the limited amount of text a Claude model can reference when generating a response.